**Resumed once, got `pause_turn` again. Did my resume fail?**

*I treated resuming as a single retry, so a second pause looks like a malfunction to me.*

A second pause is allowed. When you resume a paused turn with Claude's advisor tool (beta, Messages API), the API runs the pending advisor call and the executor model's turn continues in the new response. That response can end in `pause_turn` too. Repeat the step: append the assistant message unchanged and resend with the same advisor tool and the `advisor-tool-2026-03-01` header. A loop suits this better than a one-shot retry.

One exception applies. If the request enables Resumable Messages, which are in beta, continue the paused response with its resumption token. A continuation that enables Resumable Messages but has no token can return a 400 error.